Keeping a chat input in step with the host's settings in a Zoom Video SDK for Web app means reacting when the privilege changes. In the Zoom plugin's chat guide, a value of `ChatPrivilege.NoOne` leads to a disabled input and the notification "Chat has been disabled by host", while every other value leads to an enabled input. The value is read from `payload.chatPrivilege` in a listener for the `chat-privilege-change` event.

```javascript
client.on('chat-privilege-change', (payload) => {
  console.log('Privilege changed:', payload.chatPrivilege);
});
```